A paralegal at a manufacturer, who works under the company's attorneys, is asked during setup to describe her role. Her colleague in procurement will install the same tool and can call outside counsel when needed. Neither is sure which option fits.

The question comes from the cold-start-interview skill of the employment-legal plugin in Anthropic's claude-for-legal repository, which asks who will use the plugin day to day. It offers three choices:

1. Lawyer or legal professional: an attorney, a paralegal, or legal ops working under attorney oversight.
2. Non-lawyer with attorney access: a founder, business lead, contracts manager, HR or procurement person who has an in-house or outside attorney to consult.
3. Non-lawyer without regular attorney access, who handles the matter alone.

The paralegal picks option 1. Her procurement colleague picks option 2, because he is not a lawyer but has an attorney he can consult.